A hospital pharmacist reviewing a draft trial protocol sees a careful argument for how much of the new drug participants will take, but not a word on why the comparison drug is given as it is. He suspects something is missing.

He is right by the standard of the NIH/FDA clinical protocol template in the anthropics/healthcare clinical-trial-protocol skill. Its Section 4.3, Justification for Dose, asks authors to justify the route of administration, the planned maximum dosage, and the dosing regimen, including the starting dose. That justification covers both the study intervention(s), meaning the drug, biologic or device under study, and the control product(s).

He returns the draft with a request: for the new drug and again for the comparison drug, state the reasons for the route, the planned maximum dosage, the regimen and the starting dose.